All project files, found in the Pages menu, is where a project moved from standalone Claude Design to Claude keeps pages in folders and other files. To delete a page, open the Pages menu, click "…" beside it and choose "Delete"; this can't be undone. A moved template arrives like any other project and isn't listed as a template, so duplicate it to start from it. Local folders can't be attached on the web. Claude for Mac, Claude for Windows or Claude Code handle that instead.